Lucía, a freelance developer, already holds a certificate and private key for her test machine. She wants the MCP Inspector's page to load over an encrypted connection, and she is about to install a reverse proxy for that single purpose.

The proxy isn't required. The MCP Inspector, which connects to and tests Model Context Protocol servers, can serve its UI over `https` itself when two environment variables are set: `INSPECTOR_TLS_KEY_PATH` and `INSPECTOR_TLS_CERT_PATH`. Lucía points them at her key and certificate files:

```
INSPECTOR_TLS_KEY_PATH=/path/to/key.pem
INSPECTOR_TLS_CERT_PATH=/path/to/cert.pem
```

The Docker image's `HEALTHCHECK` follows along and probes over `https` when these variables are set. One caveat concerns MCP Apps: their sandbox is advertised over plain `http` by default, which an `https://` page blocks as mixed content, so behind TLS she sets `MCP_SANDBOX_FULL_ADDRESS` too.